Henrik, a freelance web developer, has been working through Anthropic's introductory developer course during lunch breaks. He is near the end and wonders whether a long exam is waiting, and whether he gets anything to mark that he finished.

Claude Platform 101, on Claude Academy, closes with one quiz only. It is labelled "Quiz 1 of 1", is titled "Claude Platform 101 quiz", and takes about 3 minutes. In the course order it comes directly after the final lesson, "Building with Claude Code". The item after the quiz is a completion badge.

Henrik's remaining steps are therefore short: finish "Building with Claude Code", set aside roughly 3 minutes for the quiz, and then move on to the completion badge, which the quiz page shows as up next.